Kwame, a new clinical trials associate, has been asked to confirm that the cover of a draft protocol is complete, but he has no checklist.

The draft came from the clinical-trial-protocol skill for Claude Code in Anthropic's `anthropics/healthcare` repository. Its Step 2 Clinical Protocol Foundation subskill generates a formal title page that appears before Section 1 and is modeled on industry-standard protocols, such as those of pharmaceutical companies. It has seven parts:

1. Metadata table
2. Protocol identifier
3. Confidentiality statement
4. Sponsor information
5. Full title
6. Regulatory identifiers
7. Footer, with the protocol identifier, version, date and a confidentiality marking such as "Confidential"

Kwame can tick these off in order. Labels like **SPONSOR:** and **TITLE:** should be in bold, with blank lines between major parts.